**Code review: a hand-written schema in the Ruby SDK**

A pull request adds contact extraction with structured outputs, the Claude API feature that makes a response follow a JSON schema. It calls Claude Opus 5.6 through the Ruby SDK and supplies the schema as a plain hash:

```ruby
client = Anthropic::Client.new

response = client.messages.create(
  model: Anthropic::Model::CLAUDE_OPUS_5_6,
  max_tokens: 1024,
  messages: [
    {
      role: "user",
      content: "Extract the contact: John Smith (john@example.com)"
    }
  ],
  output_config: {
    format: {
      type: "json_schema",
      schema: {
        type: "object",
        properties: {
          name: { type: "string" },
          email: { type: "string", nullable: true }
        },
        required: ["name", "email"]
      }
    }
  }
)
```

**First comment.** The object lacks `additionalProperties: false`. A raw schema needs that setting on every object, so add it beside `required`.

**Second comment.** `nullable` was copied from an OpenAPI spec and is not a JSON Schema keyword. Delete it before this merges.

**Third comment.** The team plans to extend this schema, so the author should review the structured outputs schema rules first. Complexity limits and property order are two of the areas they address. The other two are schema compilation and the list of supported JSON Schema features. That list matters here because any unsupported feature comes back as a 400 error.

**Fourth comment.** Ruby, along with Java and PHP, has its own options among the structured outputs SDK helpers, the topic that also explains how SDKs transform schemas. Those options are worth reading before more schema handling is written by hand.

The parsing step can stay simple: find the text block in `response.content` and pass its text to `JSON.parse`.